A game publisher's localization pipeline is being redesigned around Claude Managed Agents. The developer checks Anthropic's platform features eligibility table, sees "Yes" for several features, and assumes that the publisher's legacy zero data retention (Legacy ZDR) arrangement carries over to the new agents.

The table answers a different question. It lists features that relate to both the Messages API and Claude Managed Agents, some available in only one of them, but its values give eligibility in the Messages API. In Claude Managed Agents, no feature is eligible for Legacy ZDR or for HIPAA readiness. The single exception is self-hosted Managed Agents, and it holds under Legacy ZDR only. To keep the pipeline under Legacy ZDR, the developer can use self-hosted Managed Agents or stay on the Messages API with features rated eligible there.